The `path` argument of `client.beta.memory_stores.memories.update` renames or moves a memory, a text file in a Claude Managed Agents memory store (public beta). If the destination is already occupied, the API returns `409` with `memory_path_conflict_error`, the same error that `memories.create` gives at a taken path. Python SDK example:

```python
client.beta.memory_stores.memories.update(
    mem.id,
    memory_store_id=store.id,
    path="/archive/2026_q1_formatting.md",  # rename
)
```